**tres-erp-rule-suggestions and the tres-finance MCP server**

`tres-erp-rule-suggestions`, the ERP rule mapping skill in the TRES Finance plugin for Claude Code, routes all of its work through the tres-finance MCP server. Three kinds of operation go that way: fetching data, validating, and applying rules. The skill states the consequence directly: "No scripts or database access required." Its data-fetching steps are written as GraphQL queries.